**One broken conversation, three settings compared**

Suppose an app edits its system prompt halfway through a conversation with a Claude model that has preserved thinking. The earlier thinking blocks now fail the prefix check, the Claude API's test that `system`, `tools`, and earlier messages still match what preceded each block. What happens next is governed by `thinking.block_binding.prefix_mismatch_behavior`, a setting that requires the beta header `thinking-binding-controls-2026-08-01`.

| Value sent | Request outcome | Notes |
| --- | --- | --- |
| `"error"` | Rejected with a 400 error | The error names the first invalid block |
| `"drop_block"` | Succeeds without the invalid blocks | Those blocks aren't billed, yet dropping them can cost more |
| Omitted or `null` | Decided by the receiving model | Claude Opus 5.6 returns a 400 error; Claude Opus 5.5 may return a 400 error or no error; Message Batches API items get no error |

All three rows share two properties.

First, none of them repairs anything. As long as the edited system prompt remains, the same blocks are invalid each time they are sent.

Second, a value has no memory. It governs the single request it travels with. An app that sends `"drop_block"` on turn 8 and omits it on turn 9 gets the third row on turn 9.

One combination falls outside the table. If thinking is off, with type `"disabled"` or `"between_tools"`, including the setting at all produces a 400 error on every model.

Use `"drop_block"` to recover a specific conversation after a 400 error. Sending it on all conversations to hide errors is not recommended.